**I want my Python logs to include both request IDs from Claude Platform on AWS without losing the model's reply. Is there a way to get both from one call?**

Yes. With the Python SDK's `AnthropicAWS` client (in beta), call `client.messages.with_raw_response.create(...)`, which returns a response whose headers you can read. Afterwards, `parse()` turns that response into the message.

```python
from anthropic import AnthropicAWS

client = AnthropicAWS()

response = client.messages.with_raw_response.create(
    model="claude-opus-5-6",
    max_tokens=1024,
    messages=[{"role": "user", "content": "Name three rivers in Europe."}],
)

aws_id = response.headers.get("x-amzn-requestid")
anthropic_id = response.headers.get("request-id")
print(aws_id, anthropic_id)

message = response.parse()
print(message.content)
```

Here `aws_id` holds the AWS request ID, the one CloudTrail indexes and AWS support uses, and `anthropic_id` holds the Anthropic request ID for Anthropic support. The output from Claude Opus 5.6 is in `message.content`.